**Q: So here's my situation: I've got the company's actuals, but no budget handy and I can't remember the covenant levels. What is the portfolio-monitoring skill in anthropics/financial-services supposed to do with gaps like that?**

It is written to ask you. The skill, part of the valuation-reviewer agent plugin, tells Claude always to ask for the budget or plan to compare against if it has not been provided. If covenant levels aren't known, Claude is to ask the user for the credit agreement terms. The same approach covers metrics: the instruction reads "Don't assume sector-specific KPIs — ask what matters for this company". In your case, the skill's instructions have Claude request both the budget and the credit agreement terms.